Public network access on an Azure Key Vault has to be `"Enabled"` for Claude's customer-managed encryption keys (CMEK), because private endpoints aren't supported. For the network default action (`networkAcls.defaultAction`), two configurations are accepted: `"Allow"`, or `"Deny"` combined with Anthropic's outbound IP addresses in `ipRules`. Under `"Deny"`, run your `az keyvault key` commands from an address that the vault allows.